**Reading thinking text and signatures from a Ruby stream**

To follow Claude's thinking while a response streams through the Anthropic Ruby SDK, a program can read either the String carried by the current event or all the thinking gathered up to that point. These two values are `thinking` and `snapshot` on `Anthropic::Streaming::ThinkingEvent`. The signature that arrives in a `signature_delta` event is not read from that class. It is available as `signature` on `Anthropic::Streaming::SignatureEvent`. Below, `stream` is the result of `client.messages.stream`.

```ruby
stream.each do |event|
  case event
  when Anthropic::Streaming::ThinkingEvent
    print(event.thinking)
  when Anthropic::Streaming::SignatureEvent
    puts(event.signature)
  end
end
```